A game developer is assembling a request in Rust and wants to give the model one more tool without losing those he already listed. He sees two similar methods and is unsure which keeps the earlier entries.

The naming conventions in the CLAUDE.md of anthropics/anthropic-sdk-rust, Anthropic's Rust SDK for the Claude API, settle it. A value is built with `new(required…)`, which takes what is required, and then with setters named after the field. For a list, the two forms do different things:

- `tools([…])` replaces the list.
- `add_tool(…)` appends to it.

He wants `add_tool(…)`, since a second call to `tools([…])` would replace what he set before. The same group of conventions fixes one return type as well: a helper that sends one request returns a `Call`.